A host that Claude reaches through a Claude Tag Bundle may be missing from that Bundle's listed host rules because a credential allows it. For that reason, a full audit reads credentials together with the domain entry list. Expect the opposite surprise too: the list shows entries added in claude.ai, and any that are read-only can't be changed or removed by API. Listing uses the beta Claude Tag API, limited to Claude Enterprise organizations.